A game programmer watches Claude Code rewrite a physics module and realizes after two files that he described the wrong approach. He wants to stop it and steer, yet he fears losing the edits that were already right.

Pressing `Esc` fits this moment. It halts the current response or tool call in the middle of the turn, and Claude keeps the work completed up to that point. If he had queued any messages, Claude Code sends those next.

`Esc` does other things depending on what is on screen. With a dialog open, it closes the dialog. With a footer item selected, such as a row in the subagent panel below the prompt, it deselects that item and does not interrupt. On a permission prompt, it declines the action, exactly like answering **No** without a comment.